**Choosing a tone that preserves the relationship**

A company that must protect its legal position while keeping a business relationship is usually best served by a `measured` demand letter, since an aggressive one burns the relationship. That guidance comes with an instruction to Claude: when a user has selected a tone that looks either too strong or too weak for the facts, raise the trade-off and probe it. Both the guidance and the instruction appear under "Tone posture" in the strategic block of `/demand-intake`, a litigation-legal skill in Anthropic's claude-for-legal repository.